`cannot unmarshal !!seq into map[string]string` and `open /data/tls.key: permission denied` are two errors with which the proxy of an MCP tunnel (research preview on Claude Platform) exits. The first reports that `routes` was written as a YAML list; rewrite it in the form `routes: { name: http://host:port }`. The second arises because the proxy container runs non-root while the key file has mode `0600`; `chmod 644 data/tls.key` fixes it.